**Porting server-side fallback entries to the client side**

An entry that says `"standard"` works in Claude API server-side fallback, but it is the wrong value to copy into client-side fallback, where SDK middleware retries the refused request on another model. There, standard speed comes from a retry that has no `speed` field. You ask the middleware to remove the field from a fast mode request's retry by setting `speed` to `null` on each fallback entry (`None` in Python, `nil` in Ruby).